While reviewing a colleague's pull request, a site reliability engineer at a game studio spots a line that reads a channel identifier from a member with "parent" in its name. The field name looks identical to the ordinary channel one, and he suspects a copy-paste mistake.

The repeated name is correct. In the Anthropic Terraform provider (public beta), the `anthropic_beta_claude_tag_slack_workspace` data source uses `sources` to name the settings level each value comes from. `sources.model.slack_parent_channel` and `sources.reply_mode.slack_parent_channel` each hold a read-only String named `slack_channel_id`. Under these members it is the parent channel's identifier, and it starts with `slch_`.

The same field name and the same `slch_` prefix appear under `slack_channel`, so the enclosing member tells the two apart. He approves `sources.model.slack_parent_channel.slack_channel_id` as the path to the parent channel for the model setting, and `sources.reply_mode.slack_parent_channel.slack_channel_id` for the reply mode.